Two kinds of tool calls land in the same database table of a physics-homework helper: those that its own backend executed and those that Anthropic executed. The developer added a hand-maintained list of tool names to tell the rows apart, and the list keeps going stale.

The Claude API already labels the difference. When a server-executed tool such as web search runs, Claude's response contains a block of type `server_tool_use`, and the block's `id` begins with `srvtoolu_`. That prefix exists to distinguish the call from client tool calls, which are the `tool_use` blocks that the developer's code must run. The block also carries the tool's `name` and the `input` for the call:

```json
{
  "type": "server_tool_use",
  "id": "srvtoolu_01A2B3C4D5E6F7G8H9",
  "name": "web_search",
  "input": { "query": "latest quantum computing breakthroughs" }
}
```

Checking the stored ID for `srvtoolu_` replaces the name list.